A site reliability engineer at a media company is asked to give reviewers the text of what staff discuss with Cowork and Claude Code. Her first idea is to stream activity into the telemetry collector that her team operates.

That route exists. Cowork's OpenTelemetry logging and Claude Code monitoring are the OpenTelemetry-based alternatives, available for those two products. They push data to the company's own OTLP collector, after an admin configures an OTLP endpoint and content-capture settings. The company runs the collector and storage.

For retrieving session content, though, Anthropic recommends the Compliance API. Its session endpoints, open to Claude Enterprise organizations, are Anthropic-hosted and work by pull: she queries and exports over HTTPS. She uses a Compliance Access Key with the `read:compliance_user_data` scope against `/v1/compliance/apps/sessions/local` and `/v1/compliance/apps/sessions/remote`.